A department head at a university has a wish list for tracking Claude costs: label a single research chat with its grant, divide one project's cost 60/40 between two budgets, fix a misspelled category name, and cap spending per budget.

Project tags, in beta on Claude Enterprise, report spend by codes attached to projects, but none of these four wishes is part of the beta. It doesn't include tags on a single chat or session, splitting spend across tags, renaming tags or values, or spend limits by tag. Tags only work inside projects, so the research chat has to take place in a project tagged with the grant. Each tag holds one value per project. Because a tag name can't be changed later, it's worth checking the spelling before clicking "Continue" when the tag is created.